"There were two paired ideas in that course, and I keep mixing up which word goes with which," a school librarian named Priyanka told a colleague while drafting a workshop outline. She had written "Delegation-Discernment" on her whiteboard, and it looked wrong.

It was wrong. The Claude Academy course Teaching AI Fluency covers two loops with fixed names: the Delegation-Diligence loop and the Description-Discernment loop. Delegation pairs with Diligence, and Description pairs with Discernment. Alongside these two loops, the course covers how to teach the 4Ds.

Priyanka should correct her outline to use those exact pairings. Getting them straight also helps her finish the course, since the 12-question final quiz of Teaching AI Fluency revisits both loops and how to teach the 4Ds, together with the course's assessment and assignment strategies.